"Turn off the downstairs lights" produces an introduction, a string of separate tool calls and a long confirmation from a smart-home agent. On a small wall panel that is too much text, and the developer is paying for every token.

The effort parameter on the Claude API adjusts the tradeoff between thoroughness and token efficiency. Lowering it leads to fewer and more consolidated tool calls, less preamble and terser confirmations, which addresses all three complaints.

```
output_config: {effort: "medium"}
```

`medium` is often a favorable balance, so it is a sensible first value to try on the panel. Because the savings are traded against thoroughness, the developer should check that multi-step routines still come out right. At the other end of the range, `max` is meant for work where correctness matters more than cost.